A warehouse supervisor at a logistics firm hears that colleagues at other companies can talk to their AI assistant through a watch. His firm is on Claude's Enterprise plan, and he asks the help desk why he can't do the same.

The likely reason is a default. Claude for Apple Watch, which lets users start voice conversations or approve actions from the wrist, was off by default on Enterprise plans at launch. Enterprise is among the plans that include it, and Anthropic says an owner can turn it on. The help desk therefore passes the request to an owner at the firm. Once it is on, the supervisor updates Claude on his iPhone and opens Claude on the watch with the phone nearby. One limit remains: it isn't available to some organizations, including those that have enabled HIPAA.